**`claude-opus-5-5`, `claude-sonnet-5-5` and `claude-haiku-5-5` in the Anthropic C# SDK**

These three Claude model IDs entered the Anthropic C# SDK in three separate releases, with Opus first and Haiku last:

- `claude-opus-5-5` was added in version 12.50.0 (2026-09-22).
- `claude-sonnet-5-5` was added in version 12.51.0 (2026-09-28).
- `claude-haiku-5-5` was added in version 12.54.0 (2026-10-07).

Version 12.54.0 was the first release that included all three IDs.